**`checkout` overrides the default branch**

`checkout` tells a `github_repository` resource on a Claude Managed Agents session (beta header `managed-agents-2026-04-01`) which code to use. It takes a branch, `{type: "branch", name: "main"}`, or a commit, `{type: "commit", sha: "..."}`. Without it, the repository's default branch is used. The resource sits in the `resources` array of CreateSession, and its `url` and `authorization_token` are required.

```json
{
  "type": "github_repository",
  "url": "https://github.com/owner/repo",
  "authorization_token": "ghp_...",
  "checkout": { "type": "commit", "sha": "..." }
}
```